Hundreds of stone entries would swell the state snapshot if a Minecraft bot reported every block around it. The Agent Battle bot server avoids this by keeping only the nearest block of each type among those within 16, so stone appears once, at its closest position. Each surviving entry has the shape `{"name","pos","distance"}`. The deduplicated list is returned by `GET /state` under the key `nearby_blocks`.